**I maintain a proxy that other teams use to reach the Claude API, and it rewrites requests a bit. Sometimes that causes a 400 about earlier thinking. Wouldn't swallowing the error be friendlier?**

Let the error show. On Claude models with preserved thinking, a change to the system prompt, tools, or an earlier message can invalidate the thinking that follows. The request then fails the prefix check and can get a 400 error. When other people's requests pass through your code, your rewrites alter their conversation history, and those teams might have no means of seeing the changes or fixing them. For that reason a proxy shouldn't hide the 400. The same applies to libraries and gateways that sit between a caller and the API.